Halfway through a run, Sven's sports statistics agent sometimes needs a different model or more room for its answer. He has been discarding the runner and starting a new one each time.

`BetaToolRunner.setMessagesParams()` in the Anthropic TypeScript SDK updates the conversation parameters on the existing beta tool runner. It accepts either a new parameters object, usually built by spreading `runner.params`, or a mutator function that receives the previous parameters and returns the new ones. The function form suits values computed from old ones, such as doubling `max_tokens`.

```ts
runner.setMessagesParams({
  ...runner.params,
  model: 'claude-haiku-5-5',
  max_tokens: 500,
});

runner.setMessagesParams((prevParams) => ({
  ...prevParams,
  max_tokens: prevParams.max_tokens * 2,
}));
```

Two parameters are restricted. `system` and `tools` cannot change during a run unless Sven created the runner with `thread: false`, the option that sends the whole history with every request.